The Claude Code team's context-gathering norm was to ask Claude first rather than the author of the code. Fiona Fung said at Code w/ Claude SF 2026 that, since all the team's pull requests were assisted by Claude, the question "Who made this change?" was no longer sufficient. Team members instead worked out what they actually needed to know, such as who caused a regression, which expert could answer a customer question, or the context on a decision. They put that question to Claude and considered whether it could answer directly, with more data and context.